**Checking `block.type` when reading a response**

`block.type` tells code what kind of block it is looking at inside the `content` array of a Claude API response. Because that array can hold several kinds, including text, tool calls and thinking, code should always loop over it and test the type of each block. With the Anthropic TypeScript SDK, where `response` is the result of `client.messages.create`, this loop prints only the text blocks:

```typescript
for (const block of response.content) {
  if (block.type === "text") {
    console.log(block.text);
  }
}
```